Moderating comments on a gardening forum calls for brief verdicts, so the developer tries to stop Claude Opus 5.5 from reasoning first. Switching it off fails, capping it at a small token count fails, and neither works at any effort level.

On Claude Opus 5.5, `thinking: {type: "disabled"}` returns a 400 that begins `"thinking.type.disabled" is not supported for this model.` The budget form, `{type: "enabled", budget_tokens: N}`, gets the same error naming `"thinking.type.enabled"`. The working approach is to omit `thinking` and lower `output_config.effort`:

```json
{
  "model": "claude-opus-5-5",
  "max_tokens": 1024,
  "output_config": {"effort": "low"},
  "messages": [{"role": "user", "content": "Is this comment spam?"}]
}
```

Claude Opus 5.6 and Claude Sonnet 5.6 return the same two 400s, on Amazon Bedrock too. They also reject `thinking: {type: "between_tools"}` with a 400.